Keeping recent thinking valid in a running Claude conversation whose opening message or `system` contains an untrusted file means leaving both exactly as they were last sent. The trade-off is that Claude still reads the old copy as an instruction. Later versions of the file are appended as `tool_use` / `tool_result` pairs. This preserves only thinking generated since the last change to those parts; where such a change already happened, requests also need `adaptive` thinking and the `prefix_mismatch_behavior` value `"drop_block"`.